A pull request that alters endpoints can call for updates to `API.md`, the OpenAPI spec and the sample requests and responses. Claude can be asked to look at what changed in `src/api` and `src/routes`, make those updates (the spec only if needed), and commit the result to the same branch. Those are the instructions in the Documentation Sync on API Changes prompt from the Claude Code Action solutions guide, which ends with these lines:

```text
Use standard REST API documentation format.
Commit any documentation updates to this PR branch.
```